Wanjiru, a backend engineer, has an idea for changing how a public function in Anthropic's Rust client behaves, and she wants to propose it in the order that the maintainers expect.

The Anthropic SDK for Rust (anthropics/anthropic-sdk-rust) sets out six steps for a pull request:

1. Fork the repository and create a branch from `main`.
2. Make the changes, following the code style guidelines.
3. Add or update tests as appropriate.
4. Update documentation if the change affects public APIs or user-facing behavior.
5. Run the test suite and confirm that all tests pass.
6. Open the pull request with a clear description of the change and its motivation.

Step 4 is conditional, and it applies to Wanjiru because her change touches a public API. Her description in step 6 must cover both what she changed and why she changed it.